Marisa, a project coordinator, is getting a replacement laptop on Friday. Her company runs Claude Desktop on third-party (3P), the mode that works with the organization's own inference provider, and she has months of work in it that she wants on the new machine.

Claude Desktop on 3P handles this with an export on one device and an import on the other. On the old laptop, Marisa first checks what an export moves, then exports her data. On the new laptop, she imports that data, and two setup jobs follow: she turns on her plugins, skills, and scheduled tasks, and she sets up her local MCP servers. If the move goes wrong, she can look up the message or problem she sees, or get files that an earlier export left out.